In the partner-built Common Room plugin, the weekly-prep-brief skill has a briefing guide that sets Full research depth for two deal-related account types and gives each a different emphasis. An active opportunity, meaning an account with an open deal, gets full research with emphasis on deal signals. A renewal falling within 90 days also gets full research, but there Claude is told to put the emphasis on risk and health signals.